**Three credentials and a shared jump host**

Ingrid is deploying Claude apps gateway, the private sign-in endpoint for Claude Code users, from a bastion host that several colleagues share. She has a signing key, an Okta client secret and a database URL to store.

Anthropic's AWS example (working example, not a supported production deployment) keeps them in AWS Secrets Manager:

```bash
aws secretsmanager create-secret --name gateway-jwt-secret \
  --secret-string "$(openssl rand -base64 32)"
aws secretsmanager create-secret --name gateway-oidc-client-secret \
  --secret-string '<your-okta-client-secret>'
aws secretsmanager create-secret --name gateway-postgres-url \
  --secret-string "$GATEWAY_POSTGRES_URL"
```

Each call prints an ARN, which she notes because the ECS task definition references secrets by ARN. Her host changes one detail. A literal `--secret-string` argument shows up in the process table and in audit/EDR logs while the command runs. On a shared or monitored host, she puts each value in a `0600` file and passes `--secret-string file://<path>` instead.